**Timeline: the closing stages of skill creation in skill-creator**

Anthropic's GitHub repository anthropics/financial-services includes a skill-creator skill in its financial-analysis vertical plugin. It lays out a six-step process for building a skill, a self-contained package of a SKILL.md file plus optional scripts, references and assets. The last stretch of that process runs in this order.

**End of Step 4, editing.** After the YAML frontmatter with `name` and `description` is written, the author writes the body of SKILL.md. The body holds instructions for using the skill and its bundled resources.

**Step 5, packaging.** With development complete, the skill must be packaged into a distributable .skill file, which is what gets shared with the user. Despite its extension, this file is a zip file.

**Step 6, iteration.** This is the final step. After testing the skill, users may request improvements. Such requests often come right after the skill has been used, while the user has fresh context of how it performed.

**Inside Step 6.** The iteration workflow has four stages:

1. Use the skill on real tasks.
2. Notice struggles or inefficiencies.
3. Identify how SKILL.md or bundled resources should be updated.
4. Implement changes and test again.

The third stage points back to the material produced in Step 4: the SKILL.md file and the bundled resources that its body explains how to use.